Filing an issue, joining a group discussion, writing documentation, submitting a pull request or helping another person all count as contributing to the Model Context Protocol (MCP) project. Nobody has to meet formal criteria or wait out a period of time first. No extra permissions come with this participation, but issues and group meetings are already open to everyone. A person who has taken part in any of these ways is an MCP Contributor.